`--all` is an option of Claude Code's `claude purge` command that you pass instead of a project path. It purges the stored state of every project at once.

```bash
claude purge --all
```

The option also changes what happens to `history.jsonl`, the file of prompts you have typed. A single-project purge filters out only that project's lines, whereas `--all` deletes the file outright.